`scope` is a read-only String under `items.resource.connector_scope` in `anthropic_beta_rbac_role_permissions`, a data source of the public beta Anthropic Terraform provider. It gives the OAuth scope that a permission names, which the role may receive when tokens are minted for the connector. The field follows the same encoding rule as `tool_name`: a scope with characters outside `[a-zA-Z0-9_-]`, or one colliding with a reserved form, appears server-encoded in a stable `{prefix}_{32-hex}` form. OAuth scopes routinely contain `:` and `/`, so most appear encoded.